Sellers on a used-furniture marketplace get listing text drafted by Claude. The PHP developer matches words in error messages to decide what to show them, and wants a sturdier way to tell failures apart.

The Claude API PHP SDK has a class per HTTP status in the `Anthropic\Core\Exceptions` namespace:

| Status | Class |
| --- | --- |
| 400 | `BadRequestException` |
| 401 | `AuthenticationException` |
| 403 | `PermissionDeniedException` |
| 404 | `NotFoundException` |
| 409 | `ConflictException` |
| 413 | `ContentTooLargeException` |
| 422 | `UnprocessableEntityException` |
| 429 | `RateLimitException` |
| 504 | `GatewayTimeoutException` |
| 529 | `OverloadedException` |
| Every 5xx | `InternalServerException` |

Error codes, which name one specific cause, have their own classes too. `Anthropic\EnforcedSpendLimitReachedException` is one, and it lives outside that namespace. `RateLimitException` also catches it, so put it first.